**Onboarding letter: why our orchestrator lives outside the sandbox**

Welcome aboard. You asked why the service that drives our Claude Managed Agents sessions (a beta, header `managed-agents-2026-04-01`) does not simply run inside a `limited` cloud sandbox next to the agent. The reason is a set of Claude API errors that reach those sandboxes in stages from December 14, 2026.

An orchestrator spends its time creating and updating agents, sessions, environments and deployments, and running or unpausing deployments. From a `limited` sandbox, each of those calls fails. A key from the session's organization receives 400, and a key from another organization receives 400 or 403.

Sending session events fails with the same codes. That also rules out placing a self-hosted worker in such a sandbox: the worker reports its tool results by sending session events, so its own worker credentials meet the same rule.

Plain model calls need a closer look. A Messages API request that redeems a fallback credit is rejected whoever owns the key, with 400 for the session's organization and 400 or 403 otherwise. With another organization's key the restriction is much wider, and Messages API, Message Batches API, Models API and similar requests return 403.

New engineers often suggest changing the type of credential. Claude API access tokens fail in exactly the cases where API keys do. Other Claude credentials that belong to another organization fail on every one of the documented restricted calls.

One caution for your own work: the documented list of failing calls is not complete. The API rejects some calls that are not on it, so a call's absence from the list does not guarantee that it succeeds.